Traditional scanners miss flaws that come from an application's logic. Surfacing them in production web applications and APIs is the job of an agent that Anthropic described in May 2026: it studies application logic, links steps into chains, and adjusts as servers respond in real time, reasoning as a human penetration tester would. This AI-powered attacker runs on Claude Opus, is made by Wiz, and is named Wiz Red Agent.